The top-level `gke` setting in `cma-values.yaml`, the values file for the `cma-sandboxes` Helm chart for Claude Managed Agents (beta), depends on the DNS setup of a Google Kubernetes Engine cluster. Autopilot clusters need it, and new Standard clusters need it by default. Leaving it out on a new Standard cluster with the default setup doesn't fail the install, but the sandboxes can't resolve hostnames.